**My plugin component passed the validation scripts. By the standards of `/plugin-dev:create-plugin`, that's only part of being finished, correct?**

Correct. Being validated with utilities is one of seven quality standards that this workflow, from Anthropic's plugin-dev plugin, sets for every component of a Claude Code plugin. Each component must also follow plugin-dev's patterns, use correct naming conventions, include working examples, be properly documented, and be tested in Claude Code. The remaining standard, strong trigger conditions, applies to skills and agents. Validation and testing are listed separately, so passing the utilities does not replace trying the component in Claude Code itself.